`group_visibility_updated` is the Claude Compliance API activity, listed by `GET /v1/compliance/activities`, for an update to an RBAC (role-based access control) group's visibility policy. The `group_id` field is the tagged ID of the group concerned. Two optional arrays of objects describe the change: `policies` is the group's visibility policy after the update, and `previous_policies` is the policy before it.